Drafts is an entry in the plugins section of the Claude marketplace, at claude.com/marketplace/plugins/drafts. It is a Model Context Protocol (MCP) server that lets AI assistants interact with the Drafts app on macOS. The server reaches the app through AppleScript. Its marketplace tagline reads "MCP server for interacting with the Drafts app on macOS", and the listing carries an "Add to Claude" link.